If a request that set a manual thinking budget on Claude Haiku 4.5 starts returning an error after a switch to Claude Haiku 5.5, the cause is a breaking change: the newer model rejects manual extended thinking. The fix is to move to adaptive thinking, the default on Claude Haiku 5.5, which leaves the timing and amount of thinking to the model. The parameter it replaces is `budget_tokens`.